"FA data rarely inverts the default approach in science but meaningfully sharpens it," where FA means formative assessment. The sharpening comes from confirming which misconception is active and from locating the sticking point, either between observation and representation or between representation and explanation. To obtain it, Claude is told to ask the teacher, once the default tiered plan is generated, for exit ticket results, CER (claim, evidence, reasoning) samples or observation notes from the previous lesson. The claim and the instruction are from the science reference of the `k12-lesson-differentiation` skill in anthropics/k12-teacher-skills.